**A failed download that names a local folder**

When a download fails and your browser driver's error mentions where the file was being saved, that path stays in the text. The same is true of a path in a dismissed dialog's message, in the error text of a member (browser action), or in the one-line return value of an action like `left_click`. None of these is hidden by the beta browser toolset in Anthropic's Python and TypeScript SDKs.